**Q: Two things confuse me in my scheduled Claude Agent SDK reviewer. How does a later run remember the earlier one, and why does `StructuredOutput` show up in run summaries when I never listed that tool?**

Memory comes from `resume` in `ClaudeAgentOptions`. Pass `None` on a cold run, meaning one with no earlier session, and pass the previous run's session id on a scheduled follow-up.

`StructuredOutput` comes from `output_format`, the option that asks for a reply matching the schema you pass in. It does not come from your tool lists, and it only carries the reply. The Claude Cookbook scheduled repository reviewer sets both in Python:

```python
options = ClaudeAgentOptions(
    output_format={"type": "json_schema", "schema": schema},
    resume=resume_session_id,  # None on a cold run
)
```

The reply arrives on `ResultMessage.structured_output`.